**Handling requests after a customer's connection is gone**

Error handling for Claude Platform linked billing (beta) shouldn't expect a single status after the record linking a customer's Claude organization to your user profile ends. One request with that connection's access token might get a 401, the next a 403, and a third a 401 again, since the order isn't fixed. Prepare for both the 401 `authentication_error` and the 403 `user_profile_billing_not_authorized`.